Public companies across 65+ markets make up the coverage claimed by one plugin listed in the Claude marketplace. For those companies, the listing promises live and historical earnings calls, along with transcripts that identify the speakers. It also names slide presentations, filings, reports and summaries of events. The plugin whose listing states this coverage is Quartr.